"It's in the config, so that's what ran," says the developer of a Claude-powered puppy-training app when asked which model produced the eval baseline. The config only records what the app asked for.

What actually served the requests is reported in the response. The `/claude-api hillclimb` workflow, which compares successive versions of an app on a fixed eval, includes this check among those that must pass before round 1: run one smoke case (a single quick trial through the eval) and read the `model` field from the response rather than from the configuration. The risk being ruled out is silent server-side substitution, where a different model answers without any notice. Substitution invalidates every comparison, since a score change credited to a prompt edit could come from the model instead. If the response's `model` is not the intended one, the developer resolves that before spending a tuning round.